Under each answer, a wilderness first-aid reference app prints a small label with the model's name. The label is hard-coded to `claude-opus-5-5`, which became unreliable once the Python client got a backup model.

With client-side fallback, the beta SDK middleware that retries refused requests on other models, the response itself names the model that answered. `fallback` blocks also mark the handovers from one model to the next. Server-side fallback reports in the same way, although some details differ for non-streaming responses. The label should read `response.model`:

```python
from anthropic import Anthropic, BetaRefusalFallbackMiddleware

client = Anthropic(
    middleware=[BetaRefusalFallbackMiddleware([{"model": "claude-opus-4-8"}])],
)

response = client.beta.messages.create(
    model="claude-opus-5-5",
    max_tokens=1024,
    messages=[{"role": "user", "content": "How do I splint a sprained ankle?"}],
)
print("Served by", response.model)
```

If `claude-opus-4-8` took over, its name is the one printed.